**Repeated `Poll failed` errors that don't name the proxy**

A Claude Code self-hosted runner that repeatedly logs `Poll failed`, with a connection error making no mention of the proxy, has not been confirmed as registering through the self-hosted Agent Proxy, a public beta feature. The remedy is to bring all copies of the proxy up to date, make sure no device strips headers or query parameters, and put a new runner in place of the old one. Your Anthropic account team is the next stop should the problem remain. This log pattern counts as a failure of the runner token check.